**Q: When Claude does three searches back to back to answer one question, do the first search's results cost me anything after they arrive?**

Yes. With Claude's web search tool, search results count as input tokens while Claude keeps searching within the same turn, so the results of the first search are part of the input as the second and third searches happen.

They count again later. If the user asks a follow-up question and the conversation continues, those search results are input tokens in the later turns as well. To continue such a conversation in the Messages API, you send the assistant's content blocks back exactly as received, including each result's `encrypted_content`. All of these token charges are separate from the Claude API's search fee of $10 USD per 1,000 searches.